**My team committed a Claude Code setting I don't like. Can I undo it just for me without touching the shared file?**

Use project local settings. Put the same key in `.claude/settings.local.json` inside that project. For example, if the team's `.claude/settings.json` turns on the tips shown under the spinner, write:

```json
{
  "spinnerTipsEnabled": false
}
```

Project local settings rank above shared project settings, so your sessions in that project stop showing tips and your teammates' sessions are unchanged. If you create the file by hand, add it to `.gitignore` yourself; Claude Code keeps it out of git when it creates the file. This overrides a single-value key like this one, whereas list keys such as `permissions.allow` are combined across files.